The office manager at a landscaping company assumes that Claude keeps an employee's sensitive details out of outgoing emails, but he guesses that an internal spreadsheet or a quick chat reply might be treated more loosely. Anthropic's small-business plugin makes no such distinction. Its shared personal-data file, small-business/shared/personal-data.md, lists fields that are never reproduced, such as Social Security numbers, dates of birth and full card numbers, and says that they must not appear in any output. It names the places: not in chat, not in an HTML artifact, not in a Notion or Canva page, not in a spreadsheet, not in a CRM note, not in a draft email, and not in a log line. His spreadsheet and his chat window are therefore under the same rule as the email.